**Moving an Agent SDK agent between hosts without rewriting it**

A Claude Agent SDK agent can move from a laptop to a serverless platform to a cluster with no changes to its code, provided it is packaged in a container with a stable HTTP interface. The same image runs everywhere, and what varies is how containers are operated. The Claude Cookbook demonstrates this with one Python research agent deployed through three tiers of operational maturity, namely Docker, Modal and Kubernetes, in the notebook titled "Hosting your agent", published on May 22, 2026.